Developers coming from an API that returns tool output under a dedicated `tool` or `function` role will find a different design in the Claude API. Tool calls and their results are not split off from the conversation; they travel as content blocks inside ordinary messages. The roles that carry them are the same two used for the rest of the exchange: `user` and `assistant`.